**I've been wondering about fishing expeditions. Suppose a government sends Anthropic a sweeping, fuzzy demand for user information. Can Anthropic say no, or is it stuck complying?**

Anthropic can say no. Under its policy for governmental requests, Anthropic may reject requests for user information that are overly broad or vague. Those are two separate grounds: a request can reach too far, or it can be too unclear about what it seeks.

The wording is "may reject," so the policy leaves Anthropic that option without promising a refusal in every such case. This sits alongside Anthropic's practice of evaluating each government request to ensure that it is legally valid.